Claude Duet starts each day with a brief. In the morning it looks across your email and calendar and picks out what most needs your attention. It can also begin the first steps, such as drafting replies that you then review. As the day goes on, it sends updates about the work it is doing and follows up on threads that have gone quiet. It is designed to ask before sending a message. Claude Duet is a research preview for invited users on Pro, Max, and Ultra plans.